**How a deferred tool can be matched by its arguments**

A tool can be discovered through words in its arguments, as well as through its name and description. In the JSON definition below, the name `get_weather`, the description, and the argument names `location` and `unit` are all searchable. Argument descriptions are searchable too when a definition has them.

```json
{
  "name": "get_weather",
  "description": "Get current weather for a location",
  "input_schema": {
    "type": "object",
    "properties": {
      "location": { "type": "string" },
      "unit": { "type": "string", "enum": ["celsius", "fahrenheit"] }
    },
    "required": ["location"]
  },
  "defer_loading": true
}
```

This coverage holds for both the regex and BM25 variants of the Claude API's tool search tool, on Claude 4.5 and later models.